Four items need checking when refreshed credentials fail to clear an authentication error in Claude Code on Claude Models on Google Cloud (Anthropic managed): the Google Cloud project, the workspace ID, the IAM role, and whether `claude.googleapis.com` is enabled on the project. They come second. The first move is a credential refresh, meaning `gcloud auth application-default login` for a Google account or a new key for a service account key file, as with `Google Cloud credentials expired or invalid`. This two-stage sequence applies to the error `Google Cloud authentication failed`.